**Q: I work as a planner, not in finance exactly, and I was wondering whether the Pigment connector for Claude is aimed at someone like me. Am I right that planners count?**

Yes, planners are named directly. The Claude marketplace listing for the Pigment connector calls it "Ideal for finance teams, analysts, and planners who need quick insights from their planning data to make informed decisions." That description covers three audiences, and finance teams are only one of them. What the three have in common, according to the listing, is a need for quick insights from planning data in order to make informed decisions. The connector serves that need by letting you analyze data from your Pigment workspace without leaving Claude.